# Code review: a `managed-settings.json` that doesn't restore Claude's simulator tools

**Context:** Developers using the iOS Simulator pane (public beta) in Claude Code Desktop on macOS see "Claude's iOS Simulator tools are turned off by your organization." The message has three possible causes: a sandbox required in managed settings, Claude Desktop's `allowedWorkspaceFolders` policy on the Mac (these two apply from Claude Desktop v5.1231.0), or `disableMobileSimulatorTools`. An administrator removes each cause, or keeps the sandbox and adds an exception. This change attempts the exception.

**Submitted:**

```json
{
  "sandbox": {
    "enabled": true,
    "allowUnsandboxedCommands": false
  },
  "allowMobileSimulatorToolsOutsideSandbox": "true",
  "disableMobileSimulatorTools": true
}
```

**Comment 1, wrong type.** `"true"` is a string. Use the Boolean `true`.

**Comment 2, conflicting key.** The exception doesn't override `disableMobileSimulatorTools: true`, so delete that line. The same goes for `allowedWorkspaceFolders` if it's set on the Mac: the tools stay off until it's removed.

**Comment 3, location.** On any Mac whose MDM profile sets a policy key, the exception belongs in the profile, not this file. If the sandbox is also required in server-managed settings, add the key there too.

**Revised:**

```json
{
  "sandbox": {
    "enabled": true,
    "allowUnsandboxedCommands": false
  },
  "allowMobileSimulatorToolsOutsideSandbox": true
}
```

**Comment 4, consequence.** The sandbox stays required, but the build scripts and apps that Claude runs with the simulator tools will run on the Mac outside it.

**Rollout:** every user has to quit and reopen Claude Desktop to pick up the managed settings. Verify by having a developer open the pane and ask Claude to build and run their app.